`/model`, `/effort`, and `/fast` are among the Claude Code commands that run the moment you send them, even while Claude is working, rather than going into the queue. Each changes one setting: `/model` changes the model, `/effort` changes the effort level, and `/fast` changes fast mode. Running immediately doesn't mean they take effect at the same point. Whether the new setting reaches the turn already in progress or only your next turn is different for each of the three. Most other commands are queued and run after the turn ends.